**Q: Valid API key on my machine, yet Claude Code asks for `/login`. Managed settings have `forceLoginMethod: "gateway"`. Bug?**

That's expected. Claude Code 2.1.261 (September 4, 2026) changed machines whose managed settings pin `forceLoginMethod: "gateway"` so that they ignore a leftover API key or claude.ai login and ask for `/login`. Your key may be perfectly valid, but Claude Code disregards it under that managed setting, so run `/login` as prompted.

One exception was stated: Bedrock, Vertex AI and Foundry sessions were unaffected by the change. A colleague running Claude Code through one of those three providers wouldn't see this new behavior, which can explain different experiences within one organization.